**Proxy settings are shared across MCP tunnel routes**

The proxy settings of a Claude Enterprise MCP tunnel apply to all of its routes at once. They sit under `gateway.config` in chart values, or in `config/mcp-proxy.yaml` on Docker Compose. Any edit must keep what the other servers need, and an existing `upstream` key should be reused. Dots in a setting name stand for nesting, so `upstream.tls.include_system_cas` looks like this in chart values:

```yaml
gateway:
  config:
    upstream:
      tls:
        include_system_cas: true
```